A travel site localizes hotel listings in bulk, attaching one long style guide to every request. Its cost forecast assumes the guide is processed once and reused by all later requests, but actual reuse falls short of that.

This gap is expected on Claude's Message Batches API. Prompt caching, which reuses prompt content marked with `cache_control`, works in batches, but hits are provided on a best-effort basis. The cause is that batch requests are processed asynchronously and concurrently. Users typically see cache hit rates from 30 percent to 98 percent, depending on their traffic patterns.

The forecast should use that range instead of assuming every request hits. The site can improve its odds by putting identical `cache_control` blocks in every request, sharing as much cached content as possible, and keeping requests flowing steadily so entries do not reach their 5-minute expiry.